**How many minutes make a tool result "late"?**

*I keep seeing that word with async tools and wonder whether there's a deadline.*

No clock is involved, and the Claude Messages API measures no timeout for async tools. The terms describe position in `messages`. A call's first result is the `tool_result` in the `user` message directly after the call. Any later result for the same call is a late result.

Suppose you answer a `run_tests` call immediately with `status: "running"`. That block is the first result. The pass and fail counts that you send when the tests finish, under the same `tool_use_id`, form a late result. Model support matters here: Claude Opus 4.8 and newer models accept late results, and a request with one returns a 400 error on an older model.